**The interview synthesis prompt for Claude Cowork**

The recommended prompt for synthesizing user interviews in Claude Cowork, run against a folder containing the transcripts, is:

```
Synthesize the interview transcripts into a research findings doc. Cluster the observations into 5-7 themes, name each plainly, support each with 2-3 verbatim quotes attributed to participant ID, and end with the open questions the team still needs to answer.
```

It asks for a findings doc with a bounded number of plainly named themes, quoted evidence tied to participant IDs, and a closing list of questions that remain unanswered.